**IMDSv2 hop limit and Claude apps gateway on EC2**

The IMDSv2 hop limit on EC2 defaults to 1, which blocks the instance-metadata request made from inside the Claude apps gateway container. Every Amazon Bedrock request then returns 502, and the log shows `Could not load credentials from any providers`. Raise the limit in the launch template or with this command:

```bash
aws ec2 modify-instance-metadata-options --instance-id <id> --http-put-response-hop-limit 2
```

The change applies to every container on the instance. Prefer ECS task roles where available, or apply it on a dedicated gateway instance.